# Design note: which control covers which part of Code Mode

Code Mode, an experimental and off-by-default Claude Code feature, has Claude write JavaScript that a tool called `REPL` runs. Each control below covers one part of that execution and leaves a gap that you should plan around.

**Sandbox.** Sandbox settings apply to shell commands that the code starts. They don't confine the JavaScript, nor the file, web, and MCP tool calls it makes.

**Strict sandbox mode.** Code may ask for a command to run unsandboxed. With strict sandbox mode on, the command stays in the sandbox. In auto mode, don't count on a second check: the classifier reviews the requesting code, and the command isn't reviewed separately.

**Container or virtual machine.** Running Claude Code in one of these isolates what the sandbox leaves out, namely the JavaScript and its file, web, and MCP calls.

**`PostToolUse` hook on `REPL`.** This hook checks or redacts what the code returns, by printing a changed copy of `tool_response` as `updatedToolOutput`. It runs for ordinary completions, for background code that finishes, and for code that throws an error. Two gaps matter:

- A failing hook hides nothing. If it crashes, times out, or prints invalid JSON, Claude is given the original output. Design the hook to catch its own errors and still print a copy, with placeholder text in the fields it redacts.
- Refused calls can leak through. The `refusedCalls` field can repeat the input of a refused tool call, a Bash command for example, and it reaches Claude unchanged. The hook is therefore the wrong tool for hiding a value in such an input.